**Who actually runs the tool**

A product manager, Joaquín, watches a demo in which one typed question triggers three lookups before an answer appears. He wants to explain the sequence to his team. The demo is the TypeScript client from the Model Context Protocol (MCP) tutorial "Build an MCP client", and every query follows the same path:

1. The client adds the query to the conversation.
2. It sends the conversation to Claude together with the tool descriptions.
3. Claude decides which tools, if any, to use.
4. The client executes the requested tool calls through the MCP server.
5. The results go back to Claude.

Steps 3 to 5 repeat while Claude keeps asking for tools, up to the client's `MAX_TOOL_TURNS` limit on rounds. Claude then provides a natural language response, and the client displays it. The three lookups were requested by Claude and executed by the client.